**Worked example: three lists for an organization overview with the Anthropic Python SDK**

An administrator wants to see who belongs to one RBAC (role-based access control) group, which permissions one RBAC role carries, and what Academy enrollments the organization has. Each question maps to a beta `list` method under `client.beta.organization`, where `client` is an SDK client.

```python
org = client.beta.organization
members = org.rbac_groups.members.list(rbac_group_id)
permissions = org.rbac_roles.permissions.list(rbac_role_id)
enrollments = org.academy.enrollments.list()
```

The `members` line sends GET /v1/organizations/rbac_groups/{rbac_group_id}/members, and its value is a `SyncPageCursor[BetaRBACGroupMember]`. The `permissions` line sends GET /v1/organizations/rbac_roles/{rbac_role_id}/permissions, and its value is a `SyncPageCursor[BetaRBACRolePermission]`. The `enrollments` line has no ID in its path. It sends GET /v1/organizations/academy/enrollments, and its value is a `SyncPageCursor[BetaAcademyEnrollment]`. All three signatures also accept `**params`.

The shared wrapper type follows a wider pattern. Across RBAC groups, RBAC roles, plugins, plugin marketplaces and Academy enrollments, every method is in beta, every endpoint falls under `/v1/organizations/`, and every `list` returns a `SyncPageCursor` of that resource's items.

Suppose the overview shows that someone is missing from the group. The fix uses the members path again, this time with POST, and `member_params` holds the request parameters:

```python
member = org.rbac_groups.members.add(rbac_group_id, **member_params)
```

This call returns a single `BetaRBACGroupMember` with no page wrapper.